Reviewing the launcher for a car-repair shop's estimate agent, an engineer flags `os.environ | {...}`: the host's environment holds shared credentials, so do they end up in the container?

They don't in this Python SDK pattern for per-session sandboxes in Claude Managed Agents (beta). The merged `env` goes to the `docker` process, and only names listed with `-e` are forwarded:

```python
SANDBOX_ENV = (
    "ANTHROPIC_ENVIRONMENT_ID",
    "ANTHROPIC_WORK_ID",
    "ANTHROPIC_SESSION_ID",
    "ANTHROPIC_WORK_SECRET",
    "ANTHROPIC_BASE_URL",
)
env = os.environ | {
    "ANTHROPIC_WORK_ID": work.id,
    "ANTHROPIC_SESSION_ID": work.data.id,
    "ANTHROPIC_WORK_SECRET": work.secret or "",
}
forward = [arg for name in SANDBOX_ENV for arg in ("-e", name)]
launcher = await asyncio.create_subprocess_exec(
    "docker", "run", "--rm", "--detach", *forward, "your-image", env=env
)
await launcher.wait()
```

Here `work` is the item claimed by the SDK's poller, and `ANTHROPIC_BASE_URL` is forwarded only when it is set on the host. If the shop swaps `docker run` for another launcher, the same rule holds: forward the work item's secret, never the environment key or the API key.